Advisor threads and outcome evaluation threads are excluded from async tools in Claude Managed Agents (beta). A session with async tools still supports both advisor models and defined outcomes, but async tools don't apply on the advisor's own thread or on the thread that evaluates an outcome. The thread that consults an advisor model stays `running` during the consultation, and a message can wait for the advice.